`permissions.blockWritesOutsideWorkingDirectories` requires Claude Code 2.1.314 or later. The setting makes the Write, Edit, and NotebookEdit tools refuse paths outside the working directories, in every permission mode, so that the three tools stay inside the project. An organization can deploy it in managed settings.

```
permissions.blockWritesOutsideWorkingDirectories
```